**The `/changelog` command in Claude Code**

`/changelog` shows what is new in Claude Code since your last update, and its contents can be searched. It received this name in Claude Code 2.1.345 (December 10, 2026), which renamed the earlier `/release-notes` command. The old name was kept working, so either of these can be typed:

```
/changelog
/release-notes
```